**Q: I want to hand a Claude Managed Agents agent a goal to work toward. After I define it, do I need a second call to kick things off? And how do I match up the evaluations later?**

No second call is needed. Send a `user.define_outcome` event through the beta Send Events endpoint of the Claude API, `POST /v1/sessions/{session_id}/events`. It defines an outcome the agent should work toward, and the agent begins work on receipt, so send it only when you are ready for work to start.

For matching, read the response. Its `data` array echoes your `user.define_outcome` event, and the echo carries an `outcome_id` that the server generates. Later `span.outcome_evaluation_*` events reference that `outcome_id`, so store it.